By default, the beta worker in the Anthropic CLI (`ant`) ran tool calls one at a time, and version 2.16.0 (2026-12-03) kept that default. The release gave `ant beta:worker run` and `ant beta:worker poll` a way to run calls from different session threads in parallel: pass a number greater than 1, or a negative number to remove the limit. The flag that took the number was `--max-concurrent-calls`.

```sh
ant beta:worker run --max-concurrent-calls 2
```